`multi_file_unavailable` is a `422` error from the Compliance API's Download Code Artifact Content endpoint. It means a Claude Doc or Claude Sheet was requested without `multi_file_format=zip`, or the latest version cannot be returned as a single file. Add the parameter when the error's message says to. `file_set_unavailable`, also a `422`, occurs when the request sets `multi_file_format=zip`, the Artifact is neither a Doc nor a Sheet, and one of the latest version's files has a path the API cannot export. Do not retry that one.